**Limiting exposure when tunneling an identity provider**

Prefer an address that serves nothing except OAuth endpoints when you connect an identity provider to Claude Enterprise through an MCP tunnel. The reason is the scope of access: whatever paths the chosen internal host and port serve become available to Claude, and also to every process able to reach the tunnel's proxy. That exposure is a property of an MCP tunnel route, so the target address of the authorization server route determines how much is opened.